The admin role in a Claude Enterprise organization carries no permission to change the IP allowlist, the beta setting that limits access to the organization's covered apps to listed IP ranges. Editing it is reserved for owners and primary owners. A lockout doesn't relax the rule: adding a blocked address or turning the allowlist off still takes an owner or primary owner.